**TLS-inspecting proxies and the Claude Code VS Code extension**

A TLS-inspecting proxy is a network proxy that inspects TLS traffic. Behind one, two features of the Claude Code VS Code extension can fail: voice dictation and the **Cloud** tab. The failures can last until Claude Code trusts the proxy's certificate. In this situation the extension log, opened with the **Claude Code: Show Logs** command, can include the text `an authority that Claude Code does not trust`.